`block.from_.model` and `block.to.model` are the Python SDK attributes of a `"fallback"` content block, which the Claude API adds under beta server-side refusal fallbacks (re-running a declined request, for instance from `claude-fable-5-2`, on another model). The first names the model that declined, and the second names the model that continued. `response.content` holds one such block for each model that ran and declined the turn.

```python
for block in response.content:
    if block.type == "fallback":
        print(f"{block.from_.model} declined; {block.to.model} continued")
```

Sticky turns, which come from sticky routing, carry no fallback block.